Jun has built a saved Claude Code job that triages bug reports, and now his support tool needs a credential to start it. He cannot see where such a credential comes from.

The job is a Claude Code routine, and the experimental routine fire endpoint that starts it over HTTP needs a bearer token generated for that routine. Jun creates the token in the Claude Code web UI at claude.ai/code/routines:

1. Open the routine for editing.
2. Under **Select a trigger**, click **Add another trigger**.
3. Choose **API**.
4. In the modal window, click **Generate token**.

The token is displayed a single time and cannot be retrieved later. Jun therefore copies it while the modal window is still open and stores it as a secret that his support tool can read.